The `inference.headers` setting has no environment variable, so it can be written only in the YAML settings file of a self-hosted Claude Managed Agents server. It maps header names to values, is empty by default, and every header in it is attached to each model call. Put quotes around every fixed value. An entry with an example header name looks like this:

```yaml
x-team: "0042"
```

Without the quotes, YAML doesn't read `0042` as text, and the server refuses to start. An unquoted `true` has the same effect.